**Optional `userConfig` fields in a Claude Code plugin**

A `userConfig` option, a value that a Claude Code plugin prompts users for, can carry these optional fields in `plugin.json`:

- `required`: when `true`, the configuration dialog doesn't accept an empty value.
- `default`: a string, number, boolean or array of strings, used when the user provides nothing.
- `multiple`: allows a `string` option to hold an array of strings.
- `min` / `max`: bounds for a `number`.
- `options`: the values a `string` option accepts, shown as a picker in `/config`. It requires Claude Code v2.1.271 or later, and earlier versions can't load a plugin that declares it.